**We've got lots of wallets across several protocols. How does the TRES validation skill avoid sending one positions request per combination?**

The `tres-asset-balance-validation` skill in the TRES Finance plugin for Claude Code uses GraphQL aliases, labels such as `a1:` and `a2:` placed before each call, to batch several wallet+platform+application combinations of `getStatelessWalletsPositions` into a single query:

```graphql
query {
  a1: getStatelessWalletsPositions(walletIdentifiers: ["0x..."], platform: ETHEREUM, application: "aave-v3") {
    walletIdentifier displayName positionType platform id
    children { symbol amount assetIdentifier fiatValue }
  }
  a2: getStatelessWalletsPositions(walletIdentifiers: ["0x..."], platform: ETHEREUM, application: "verse") {
    walletIdentifier displayName positionType platform id
    children { symbol amount assetIdentifier fiatValue }
  }
}
```

Batch size has a ceiling. The skill keeps each batched query to about 6 aliases at most to avoid timeouts, so a longer list of combinations needs more than one query.